Automated misuse checks keep running even when an organization owns the bucket and staffs the safety review itself. To perform those checks, Anthropic's systems put Sealed Safety Data into the customer-owned bucket and later read it out again for automated safety monitoring. The Claude Platform offering under which an organization brings storage of its own and carries out its own review is Enterprise Frontier Safeguards (EFS).